# Questions and Answers: Commands in Claude Code 2.1.154

**What did fast mode cost on Opus 4.8?**
Claude Code 2.1.154 priced fast mode on Opus 4.8 at 2x the standard rate for 2.5x the speed, a fraction of its previous cost.

**How was fast mode used on Opus 4.6 after that release?**
The environment variable `CLAUDE_CODE_OPUS_4_6_FAST_MODE_OVERRIDE` was deprecated and scheduled for removal on 06/01. The replacement was to run `/model claude-opus-4-6[1m]` and then `/fast on`.

**Does `/simplify` hunt for bugs?**
As of 2.1.154 it does not run the full `/code-review --fix` bug-hunting review. It performs a cleanup-only review for reuse, simplification, efficiency and altitude, and then applies the fixes.

**Can a plain shell command run as a background session?**
Yes. Inside `claude agents`, typing `! <command>` starts one that you can attach to and detach from. The command-line form is:

```bash
claude --bg --exec '<command>'
```

**How is a plugin that ships disabled turned on?**
Plugins gained the option of declaring `defaultEnabled: false`, either in `plugin.json` or in a marketplace entry. A user enables such a plugin with `/plugin` or `claude plugin enable`. Dependencies of enabled plugins are still enabled automatically.

**What does "suggested for this directory" mean?**
It is an annotation in the `/plugin` Discover tab, which pins plugins whose relevance signals match the current directory.

**Which browser does Claude in Chrome use when several are connected?**
The user picks. The choice is made through `/chrome` → "Select browser…", or in-chat at the moment a browser action runs with multiple browsers connected.